On Claude Platform, the feature called structured outputs takes a JSON schema as part of a request and makes Claude's response follow it. The developer writes the schema, which describes the shape of the JSON that should come back, and sends it with the request. A schema for a product comment might name four fields: a category, a confidence score, a list of tags and a sentiment. The feature is stable and works with supported models such as `claude-opus-5-6`.